A Claude Enterprise organization that wants one view of engagement, adoption, and cost across chat, projects, Claude Code, and further Claude products should query the Claude Enterprise Analytics API. The need is narrower for a Claude Platform organization that wants to see each user's Claude Code productivity day by day. Those daily per-user figures come from a part of the Admin API called the Claude Code Analytics API.